**Q: I thought every call had to carry an `x-api-key` header. Do I need it to download artifact content through the Compliance API?**

A: For this endpoint, `x-api-key` is marked optional. Anthropic's example request for Download artifact content, in the Claude API's Compliance API, leaves that header out. It authenticates with a bearer token in the `Authorization` header, reading the key from the environment variable `ANTHROPIC_COMPLIANCE_API_KEY`:

```bash
curl https://api.anthropic.com/v1/compliance/apps/artifacts/$ARTIFACT_VERSION_ID/content \
    -H 'anthropic-version: 2026-10-21' \
    -H "Authorization: Bearer $ANTHROPIC_COMPLIANCE_API_KEY"
```

Only two headers appear in that request, `anthropic-version` and `Authorization`. `$ARTIFACT_VERSION_ID` stands for the tagged ID of the artifact version whose full text you want.